Rosa runs a small translation agency and keeps one browser tab open for Claude all day. She copies text out of spreadsheets, chat threads and slide decks, pastes it into that tab, and copies the answers back. She assumes this is the only way to use Claude.

The app she uses, Claude.ai, is just one way of working with Claude. It runs as web, desktop and mobile apps and is best for general tasks, research, writing, analysis and file creation.

Claude is also available in specialized tools made for the places people already work: Claude Code for software development, Claude Cowork for complex multi-step tasks, Claude Tag in Slack, Claude Design for UI prototypes, Claude for Microsoft 365, and Claude in Chrome. Rosa can keep Claude.ai for general writing, use the Excel and PowerPoint sidebars of Claude for Microsoft 365 for her files, and use Claude Tag if her threads are in Slack.